To keep what Claude remembers about you when your organization leaves Claude Enterprise for Claude Desktop on a third-party provider (Claude Desktop on 3P), you copy it over yourself. While still in claude.ai, ask Claude to write out your memories, then copy the result. Choose the destination by how widely each item should apply. Anything meant for one project's sessions belongs in that project's instructions. Anything you want in all of your sessions belongs in Global instructions, which you reach through Settings > Cowork and the "Edit" control beside Global instructions.